**Governing a catalog of Agent Skills**

An Agent Skill is a directory that holds a `SKILL.md` file and any bundled files, and it gives Claude instructions for a particular workflow. An organization with many Skills needs a way to know what exists, who looks after it, and who should be using it. Three practices address this: naming, a registry, and bundling by role.

Names should follow one consistent convention across the whole organization. Alongside the names, the organization maintains an internal registry with an entry for every Skill. An entry has five fields:

- **Purpose:** the workflow that the Skill supports.
- **Owner:** the team or individual responsible for maintaining it.
- **Version:** the version that is currently deployed.
- **Dependencies:** any MCP servers, packages, or external services that it requires.
- **Evaluation status:** the date of the last evaluation and its results.

Bundling addresses the user's side. Skills are grouped by organizational role so that each person's active set stays focused, and a bundle holds only the Skills that matter to that role's daily workflows. A sales bundle might cover CRM operations, pipeline reporting, and proposal generation. Engineers would get code review, deployment workflows, and incident response. A finance bundle could combine report generation, data validation, and audit preparation.

The Skill directories themselves belong in Git. Each one maps naturally to a tracked folder, and Git supplies a history of changes, review through pull requests, and the ability to roll back.